**Is there a quick checklist in the Zoom plugin for when a Virtual Agent integration misbehaves? I don't want to read the whole doc tree.**

Yes. The Zoom plugin in the `partner-built` folder of Anthropic's GitHub repository anthropics/knowledge-work-plugins includes a file titled "Virtual Agent 5-Minute Runbook", at `skills/virtual-agent/RUNBOOK.md`. The plugin is a Claude plugin for planning, building and debugging Zoom integrations, and this runbook is its checklist for Zoom Virtual Agent.

It has five parts, in this order:

1. Credentials and product access
2. Browser or WebView readiness
3. Lifecycle order
4. Native bridge (Android/iOS)
5. Drift check

Each part is a short list of items to confirm, verify or do, running from the license and API key through to naming differences between docs and samples.